The targets list of a Claude Tag Bundle, a named set of access such as connectors and repositories, reports the Bundle's attachments to Slack channels and Slack workspaces only. Any other kind of attachment has to be checked in claude.ai. The Claude Tag API is in beta and limited to Claude Enterprise organizations. This Python SDK example prints the ID and type of each target of one Bundle:

```python
client = anthropic.Anthropic()

targets = client.beta.organization.claude_tag.bundles.targets.list(
    "capp_011CZkZjLP1cWxj5EtMmdgbq"
)

# Automatically fetches more pages as needed.
for target in targets:
    print(f"{target.id}: {target.type}")
```